A game studio hires a freelancer for a six-week prototype that calls the Claude API. The lead developer usually handles this by creating a key and setting a calendar reminder to delete it, and the reminders are often ignored.

The Claude Console has a built-in answer. Since July 8, 2026, an expiration can be chosen at the time a key is created. This applies to API keys, created on the Console's API keys page (platform.claude.com/settings/keys), and to Admin API keys, created on the Admin keys page (platform.claude.com/settings/admin-keys). The choices are a preset, a custom duration, or **Never**. For the freelancer, the lead can enter a custom duration that matches the contract. Keys that already existed when the option launched were left unaffected, so the studio's older production keys did not gain an expiration from this change.